# Claude Fable 5.1: Profile of a Legacy Model

Anthropic released Claude Fable 5.1 on September 1, 2026, and developers call it on the Claude API as `claude-fable-5-1`. Its lifecycle status is Active (legacy). The model remains available, but Claude Fable 5.2 has succeeded it as the current Fable model, and Anthropic suggests that users consider migrating. Retirement will come no sooner than September 1, 2027. That date is the earliest possible one rather than a scheduled shutdown.

## Input and output

Claude Fable 5.1 takes text and images as input and replies in text. The context window holds 1M tokens, and output is limited to 128K tokens on the synchronous Messages API.

## Thinking

There is one thinking mode on Claude Fable 5.1, adaptive thinking, and it is always on. Under adaptive thinking, the model itself decides how much to think. The developer steers that depth with the `effort` parameter, whose default on the Claude API is `high` for this model. Extended thinking, the manual mode configured with `budget_tokens`, is a feature of earlier models and is not a mode of Claude Fable 5.1.

## Knowledge

Two cutoff dates describe what Claude Fable 5.1 knows, and both fall in June 2026. One is the training data cutoff. The other is the reliable knowledge cutoff, which marks the date through which a model's knowledge is most extensive and reliable.